An import error greets the developer of a ski resort snow report bot. She was writing the function that approves or rejects web addresses and guessed where its error class and context type live.

For a URL policy in the Claude SDK browser toolset (beta), two names are needed. `ToolError` is what the policy raises to refuse a URL, and `BetaURLContext` is the type of the context argument the SDK passes in. Python takes them from two modules:

```python
from anthropic.tools import ToolError
from anthropic.tools.browser import BetaURLContext
```

TypeScript takes both from a single path, with `BetaURLContext` imported as a type:

```typescript
import { type BetaURLContext, ToolError } from "@anthropic-ai/sdk/helpers/beta/toolsets";
```

With those in place she can write the policy and pass it to her browser driver as `url_policy` in Python or `urlPolicy` in TypeScript.